An inventory of a SearchAtlas account, with a quota summary, is available in the SearchAtlas Toolkit plugin for Claude. It spans the user's whole account and includes every OTTO project, brand vault, GBP (Google Business Profile) location, PPC (pay-per-click) campaign, content artifact and AI visibility project. This overview comes from the `/my-account` command.